**Minimal config for full SDK logging through pino?**

*`@anthropic-ai/sdk`, TypeScript, pino. Want every message the client emits. Snippet please.*

Set `"debug"` in two places, once on pino and once on the Anthropic client:

```typescript
import Anthropic from "@anthropic-ai/sdk";
import pino from "pino";

const logger = pino({ level: "debug" });

const client = new Anthropic({
  logger: logger.child({ name: "Anthropic" }),
  logLevel: "debug"
});
```

The client's `logLevel: "debug"` makes the Anthropic TypeScript SDK forward all of its messages to the logger. Pino's `level: "debug"` makes pino show them. Leave that second setting out and pino uses its default level, `"info"`, which hides debug messages even though the SDK sent them.

Expect only the message text in the output, because pino doesn't print the headers and bodies that the SDK's default logger shows.